**A `Bash(git push *)` deny rule in managed settings**

A deny rule such as `Bash(git push *)`, placed in managed settings, stops the pushes that Claude Code's `/ship` command makes itself. `/ship` then leaves its commit and push steps to you. The rule also means that no watch starts. A watch is the ongoing work in which Claude checks the pull request, handles failing checks, merge conflicts, and reviewers' comments, and pushes fixes.